Lena, Extuitive's plugin in the Claude marketplace, covers Meta advertising operations as well as campaign launches. Its listing says users can list and update campaigns, ad sets and ads, manage audiences, and check ad identities and account setup. All of these tasks can be done without opening Ads Manager. The plugin is meant for people running paid social on Facebook and Instagram.